**A budget change as a way back into a turn**

A session budget on a self-hosted Claude Managed Agents server holds a turn only while it stays in place. If someone raises the budget or removes it, a session that is at its budget can continue that turn. Archiving closes this path and doesn't require pausing the agent again. Because archiving is permanent and the session can lose `/workspace`, copy the session's files before you archive.